API version `2026-10-21` of the Claude API shipped on October 21, 2026. Anthropic released new client versions the same day, and each one sent this API version by default:

- Python SDK 2.0.0
- TypeScript SDK 1.0.0
- C# SDK 13.0.0
- Go SDK 2.0.0
- Java SDK 3.0.0
- PHP SDK 1.0.0
- Ruby SDK 2.0.0
- `ant` CLI 2.0.0

A migration guide explained how to upgrade to the new API version.